**Applying plugin changes and building on the Claude API**

Pending plugin changes can be activated in Claude Code without restarting it, and the command that does this is `/reload-plugins`. For a developer building an application with the Claude API and the Anthropic SDK, there is a dedicated skill named `/claude-api`. Version 2.1.69 of Claude Code was the release that added both the command and the skill.